**`background service did not become reachable within 45s` (Claude Code before v2.1.246)**

This message belongs to Claude Code versions earlier than v2.1.246. On those versions, when the background service that hosts background sessions exited early, the failure surfaced only after a 45-second wait, and the message left out the error line the service had printed. From v2.1.246 on, Claude Code reports the failure together with the service's error line, under the reason `background service exited before it became reachable`.